The shared contract in the Canopy build plan is the `shared/` package, named `@canopy/shared`, whose Zod schemas define the API of the Canopy project management app. The plan, from Anthropic's archived repository anthropics/riv2025-long-horizon-coding-agent-demo, calls it the foundation: "write FIRST, never drift". Lambda handlers import from `@canopy/shared` for validation and keep no duplicate types. The frontend API client is typed against `shared/endpoints.ts`, with "no freestyle types".